**Installing MCP TypeScript SDK v2**

`@modelcontextprotocol/server` is the v2 server package of the Model Context Protocol (MCP) TypeScript SDK, and it is installed together with `zod`. Anthropic's mcp-builder skill lists three install commands in its SDK v2 guide. The first applies to every server, the second only to a server that uses the Streamable HTTP transport, and the third adds the development dependencies.

```bash
npm install @modelcontextprotocol/server zod
npm install @modelcontextprotocol/express @modelcontextprotocol/node express   # Streamable HTTP only
npm install -D @modelcontextprotocol/client typescript tsx @types/node @types/express
```